A school district rents its unused buildings to nonprofits, and the C# developer of its facilities portal wants to port Anthropic's legal summarization example for the Claude API. Searching the C# version for `summarize_document` turns up nothing.

The function is spelled to suit each language. Python calls it `summarize_document()`, C# uses `SummarizeDocument()`, PHP uses `$summarizeDocument()`, and TypeScript, Go and Java share `summarizeDocument()`.

It needs two inputs: a string holding the document's text and a list of the details to extract, such as parties or rent. From those it assembles a prompt with three parts, namely the details, the instructions for summarizing, and the document. The Python signature and call show the shape to reproduce:

```python
def summarize_document(
    text, details_to_extract, model="claude-opus-5-6", max_tokens=16000
):
    ...

sublease_summary = summarize_document(document_text, details_to_extract)
```

In C#, the two variables passed in are named `documentText` and `detailsToExtract`.